**Which Claude Tag routines survive a workspace disconnect?**

After an Owner disconnects a Slack workspace from Claude, routines set up in its channels are deleted, yet one kind of scheduled or run-once task stays: the routines members created in one-to-one direct messages with Claude. Ownership explains the difference, since each of these Claude Tag routines belongs to the Claude account of the member who set it up. To get rid of one, that member asks Claude to delete it in the direct message where it was created. If the member is removed from the Claude organization, their direct-message routines are turned off.